**Two engineers port a Claude agent to a platform with fewer beta headers**

Mira and Tom maintain an agent that runs on a Claude model with preserved thinking. The new deployment target doesn't take the `inline-tools-2026-09-15` header, and they won't be sending `mid-conversation-system-clear-at-2026-08-21` there either.

**Tom:** We define late-arriving tools inline today. What replaces that?

**Mira:** Put the new tool at the end of `tools` with `defer_loading: true`, then offer it by name in a `tool_addition` block of a system message. The beta header for that is `mid-conversation-tool-changes-2026-07-01`.

**Tom:** Doesn't touching `tools` fail the prefix check? I thought a change before a thinking block could invalidate it and get us a 400.

**Mira:** Appending a deferred tool isn't a change. A tool with `defer_loading: true` is outside Claude's context and outside the prefix check until a message or tool search result refers to it. During that window we can add it, update it, or remove it.

**Tom:** And once we've offered it?

**Mira:** From then on, those edits are changes.

**Tom:** Could we skip the system message and set `defer_loading` to false?

**Mira:** No. Turning the flag on or off counts as changing `tools`.

**Tom:** What about our one-turn lint reminder? It relies on `clear_at: "next_user_message"`.

**Mira:** Without the clear-at header it goes out as a plain system message, and we leave it where it is. Nothing ever clears it, so every reminder we send adds to the pile Claude reads.

**Tom:** And if we ever use a model that takes no system messages?

**Mira:** The reminder goes into the user message as a text block.